Before a JavaScript or TypeScript program can call Claude on Google Vertex AI through Anthropic's library, it needs the package as a dependency and the client class in scope. The line that brings in the class is `import { AnthropicVertex } from '@anthropic-ai/vertex-sdk';`. That import depends on the package having been added with `npm install @anthropic-ai/vertex-sdk`. The package is the Anthropic SDK for Google Vertex, and `AnthropicVertex` is its client.